The stream-before-send loop of Anthropic's `ant` CLI drives a Claude Managed Agents session (beta) in five ordered steps: open the event stream on a file descriptor through process substitution, let it connect, send the kickoff message, read events, and release the descriptor. It needs `ant` 2.14.1 or later and `jq`.

```sh
exec {stream}< <(ant beta:sessions:events stream --session-id "$SID" --format jsonl)
sleep 1
ant beta:sessions:events send --session-id "$SID" > /dev/null <<'YAML'
events:
  - type: user.message
    content:
      - type: text
        text: Summarize the repo README
YAML
while IFS= read -r -u "$stream" event; do
  case $(jq -r .type <<<"$event") in
    session.status_idle|session.status_terminated) break ;;
  esac
done
exec {stream}<&-
```